To get from net income to operating cash flow, Claude works through two groups of rows. The first adjusts for depreciation and amortization, stock-based compensation and other non-cash items. The second, headed `Changes in WC:`, covers working capital movements in accounts receivable, inventory, accounts payable and other working capital. The result is the Cash from Operations line in Step 5 (Build Cash Flow Statement) of Task 2 in the initiating-coverage skill, in the equity-research plugin of Anthropic's financial-services repository.